`scope` names the set of OAuth scopes attached to a profile in `ant`, Anthropic's command-line client for the Claude API. It gets there in one of two ways. Passing `--scope` to `ant auth login` requests the set at login, and the set then persists on the profile. The same value is also a config key that `ant profile set` can edit. That edit behaves like other profile config changes: the new scopes take effect only once `ant auth login` has been run again under the profile.